**Does a worker need anything handed to it by the code that spawns it?**

*My scheduler starts a Claude Managed Agents worker for each job on our self-hosted environment. The filesystem is POSIX, `/mnt/memory` is writable, and the worker version is current. Have I missed a requirement for memory stores?*

One remains: the work item's secret. A work item is what a worker claims in order to serve a session. When your own code is what launches the worker, as your scheduler does, that code has to forward the work item's secret to the worker. This sits alongside the other three requirements for memory stores in self-hosted sandboxes (beta): a worker that can mount stores, a POSIX filesystem, and a writable `/mnt/memory` directory.